**Receiving MCP events with no public endpoint and no held connection**

A client sitting behind NAT exposes no public address, and a stateless or serverless server may be unable to keep connections open or send outbound HTTP requests. Such deployments can still use the Model Context Protocol (MCP) Events extension, provided they accept that the interval between requests sets the latency. The mode built for these conditions is poll, the baseline of the three modes in SEP-3415 (2026-10-05), where the client asks for events with `events/poll`. Modes are advertised per event type, and none is mandatory.